**Is there one shared tester roster for all our Linked billing apps?**

*Priya already tests our analytics app, so I expected her to be able to link to our new support app too.*

There is no shared roster. With Linked billing, a beta feature of Claude Platform OAuth, each app has its own **Test users** list, which names the only people who can link an organization before that app is live. Priya's place on the analytics app's list gives her no access to the support app, and its approval page will refuse her until you add her there.

Each list holds up to 10 people. To add her, open the support app in the Claude Console, enter her Claude account's email address under **Who can link** on the **Settings** tab, click **Add**, then click **Save changes**.